Someone closing the books who needs a balance sheet layout, an indirect-method cash flow layout, or a checklist of period-end entries can find all three in one file of Anthropic's knowledge-work-plugins repository on GitHub. That file lists eight common period-end adjustments and six reclassifications, and it also summarizes how a cash flow statement is presented under ASC 230 / IAS 7. It is `finance/skills/financial-statements/SKILL.md`, the `financial-statements` skill of the finance plugin, invoked as `/financial-statements`. Its outputs are meant for review by qualified financial professionals.